Three hours into refactoring a billing service, Devraj notices that Claude Code's suggestions have become shallow. No error has appeared. He posts in the team chat that the model must have been swapped for a weaker one behind his back.

That explanation is unlikely, because Claude Code doesn't silently change model versions. When answers seem less capable than expected and no error is shown, the cause is usually the state of the conversation, not the model itself.

Devraj can check this with a few commands inside Claude Code. `/model` confirms which model he is on, `/effort` shows the current reasoning level, and `/context` shows how full the context window is. The `/doctor` checkup flags oversized memory files and unused extensions. Claude Code can switch to a fallback model in a few defined cases, and each of those shows up in a transcript notice, in `/model`, or in both.